A tabletop-campaign assistant on Claude Sonnet 5.5 adds and removes tools as players change scenes. Afterwards, some Claude API requests fail with ``Invalid `signature` in `thinking` block. The block is bound to a different conversation.``

Claude Sonnet 5.5 thinking blocks fall under the history-editing check, which fails when the system prompt, tool list or an earlier message changed since the block was produced. With `prefix_mismatch_behavior` unset, a failing request might or might not get the 400. Retrying the same body never clears it.

One remedy is to resend with `thinking.block_binding.prefix_mismatch_behavior: "drop_block"` under the beta `thinking-binding-controls-2026-08-01`. That beta is available on the Claude API, Claude Platform on AWS, Bedrock and Vertex, and is unconfirmed on Foundry. Without the header, the field is a 400. Claude Sonnet 5.5 accepts `block_binding` only with thinking on, so it cannot accompany `thinking: {type: "between_tools"}`.